# Scoping memo: test-writing agent on the self-hosted server

**Request.** The platform team wants an agent that writes unit tests for a GitHub repository. It will run on our self-hosted Claude Managed Agents server, which has the same API as the hosted service, with workers that we operate ourselves. The prototype follows the hosted GitHub guide's example agent.

| Requirement | Work on our server |
| --- | --- |
| Work in the repository | Allow the Git host in the server's settings. The example agent also needs `api.githubcopilot.com` on the allowlist for MCP servers. |
| Apply our testing conventions | Upload a custom skill, with its files in one top-level folder, as in `my-skill/SKILL.md`. The prebuilt skills in the hosted Skills guide's examples aren't available. |
| Remember earlier sessions | Give each of our workers a writable `/mnt/memory` directory. |
| Receive inputs and return results | Use the sandbox's working directory or the Files API, the two routes for data into and out of a session. |
| Define the agent's model, system prompt and versions | Review the definition, because some fields depend on the server's inference provider. |
| Hand modules to other agents | Ask the administrator about dynamic workflows, which the server's settings can limit or turn off. |

**Out of scope.** The request mentions a grader that scores the tests against a rubric. That feature is called outcomes, and a self-hosted server doesn't have it. A client that sends `user.define_outcome` receives a `400` error. We will describe the task, including what a finished test suite looks like, in a `user.message` event.